At a drive-through ordering kiosk, each spoken order is transcribed and then turned into menu items while the customer waits at the speaker. The pause feels long, and the developer wants to know which Claude model responds soonest.

Comparative latency ranks models against the rest of the current lineup, and Claude Haiku 5.5 leads it.

| Model | Comparative latency |
| :-- | :-- |
| Claude Haiku 5.5 | Fastest |
| Claude Sonnet 5.6 | Fast |
| Claude Opus 5.6 | Moderate |
| Claude Fable 5.2 | Moderate |

These labels are relative and promise no particular response time. Actual latency depends on prompt length, output length and thinking effort. After choosing `claude-haiku-5-5`, the developer still has three things to tune: how much menu text goes into the prompt, how long the reply is, and the effort parameter, which steers how deeply the model thinks and defaults to `medium` on the Claude API.